**Why does the Compliance API's file error show an ID I never sent?**

*I requested a `claude_file_...` ID and got back something that looks unrelated:*

```text
File not found: 0d3b8f72-6c1e-4a59-b2de-7f4c9a1e5b60
```

It is the same file. For IDs of the `claude_file_...` kind, this 404 `not_found_error` names the file by its underlying UUID instead of echoing the ID from your request. Both the file endpoints and the generated-file endpoints return this body for such IDs.

The error means one of two things: no file with that ID exists in an organization your key can read, or the file has been deleted. Since the message doesn't repeat your ID, log the ID you requested alongside the error so you can match failures to your own records.